**Undoing a mid-conversation removal**

A translation agency's assistant trims its tools as a project advances, and one trim broke conversations in which slow document jobs had reported back later. A `tool_removal` block had withdrawn the wait tool, which async tools on the Claude Messages API need while `messages` hold running or late results.

Add it back with a `system` message at the end of `messages`, after the last `user` message:

```json
{
  "role": "system",
  "content": [
    {
      "type": "tool_addition",
      "tool": { "type": "tool_reference", "name": "wait" }
    }
  ]
}
```

The reference names the wait tool's entry in `tools`. Keep that entry, because a `tool_addition` block can't define the wait tool. Without a thread, keep this message in `messages` on later requests too. On a message thread, send the block in the continue request that sends the result.